`pack.mjs`, the script that packs an html-plan page into one file (the plugin lives in anthropics/claude-plugins-community on GitHub), also acts as a linter. It checks every block using the same parsers the browser uses, and it checks the shape of the plan's tree of claims. Results come in two kinds. Errors stop the write. Warnings are budgets for words and phone width, and the skill's blocks reference says to "fix them or accept them knowingly."